Should a developer edit an agent's cron hour each time New York switches between EST and EDT? With Claude Managed Agents scheduled deployments (beta), which launch sessions on a cron schedule, no edit is needed: an 8:00 PM job written as `"0 20 * * *"` in `America/New_York` stays at 8:00 PM on local clocks. This behavior is literal wall-clock matching. Its exceptions fall on the transition days, since a nonexistent spring-forward time such as 2 AM gets no run and a repeated fall-back time gets two.